Every internal repository at Tomasz's company has a name starting with `acme-private`, and he has been reminding Claude Code in each session not to open pull requests against them. He wants the restriction enforced without repeating himself.

His MCP server is named `github`, and its tool `create_pull_request` takes a `repo` parameter. A deny rule in a Claude Code settings file can match on that parameter:

```json
{
  "permissions": {
    "deny": ["mcp__github__create_pull_request(repo:acme-private*)"]
  }
}
```

With this in place, Claude Code blocks calls to `create_pull_request` when `repo` starts with `acme-private`; the `*` covers whatever follows the prefix. The `github` segment is the name Tomasz gave the server. Parameter rules for MCP tools in settings files need Claude Code v2.1.352 or later.